**Q: My deserializer treats everything under `usage` in the Claude Messages API response as an integer, since it's just token counts. Why does it choke?**

The assumption is off: `usage` holds more than token counts. A response from the Claude Messages API (`POST /v1/messages`) also places `inference_geo`, `service_tier` and `speed` in that object, and in Anthropic's example response all three are strings:

```json
"usage": {
  "inference_geo": "global",
  "service_tier": "standard",
  "speed": "standard"
}
```

This excerpt leaves out the rest of `usage`. In the example, `inference_geo` is `"global"`, while `service_tier` and `speed` are both `"standard"`. Your parser also needs to handle nested objects, because `cache_creation`, `output_tokens_details` and `server_tool_use` are objects that contain their own counts.